A furniture wholesaler's catalog team has a checklist for its new content system: upload supplier spec sheets, process thousands of product descriptions in bulk, run small scripts on dimensions, call an in-house stock lookup, and later add an autonomous agent. Purchasing wants it all billed through AWS, and the developer fears having to give up items on the list.

Claude Platform on AWS, launched on May 11, 2026, matched the checklist. It runs the Claude API on Anthropic-managed infrastructure accessible through AWS, with AWS billing and IAM authentication. At launch, native AWS endpoints exposed:

- the full Messages API
- the Files API, for the spec sheets
- the Message Batches API, for the bulk descriptions
- code execution, for the scripts
- tool use, for the stock lookup
- Claude Managed Agents, for the autonomous agent
- Agent Skills